A shared grocery-list app runs on a kitchen wall tablet and on the owner's phone, each storing separate tokens. To avoid a blank screen, the developer plans for the tablet to launch a fresh Claude login by itself whenever renewal fails.

That shortcut is a pitfall with Sign in with Claude (beta; it might not be suitable for production use). A refresh that returns `invalid_grant` does call for a new sign-in with offline access, the approval that lets the app keep its access. But that sign-in ends the user's tokens on other devices, so completing it on the tablet would end the phone's tokens, perhaps while its owner is in the produce aisle.

The tablet should instead treat the user as signed out, say so on screen, and offer a button. The new offline-access sign-in begins only when the user taps it.